An end customer who doesn't get Enterprise Frontier Safeguards (EFS) from a platform has to be routed with care. There is a place where EFS covers every request and where the safety data ends up held in the platform's bucket, and this customer's traffic must never go there. That place is the workspace with EFS on; the correct route is the workspace without EFS.